The Projects feature of the Bonsai plugin for Claude lets users create projects, give them budgets, and manage tasks along with their due dates. A budget can be expressed in money or in hours. According to Bonsai, this keeps work on schedule and lets the user notice a budget running low before it is gone. The example request in its listing is "Start a $5,000 website project for Acme."